**Changing effort mid-conversation without losing the prompt cache**

A long conversation may call for a different effort level in its later turns, and a developer may want to make that switch while keeping the prompt cache intact. On the Claude API this is done by placing a system message within `messages` and giving it this field:

```
output_config.effort
```

Turns after that message use the new effort. Anthropic's September 1, 2026 changelog listed three supported models on the Claude API: Claude Fable 5.1, Claude Mythos 5.1, and Claude Opus 5. The beta that provides this is called per-message effort.